The chart legend for a Claude-powered subtitle translator's eval cuts a metric name off with an ellipsis. The developer had labelled it "Fluency (1-5, judged by rubric)" so teammates would understand the scale.

For evals built with `/claude-api build-eval`, metric ids and their labels are declared under `metrics` in `.claude/hillclimb/<flow>/_state.json`, where `<flow>` names the flow being evaluated. That declaration tells the report which columns to draw.

Each `label` should be at most 14 characters, because the full viewer's legend has limited width and truncates anything longer. "Fluency" fits. The scale, the units and the definition of the metric move to `metrics.md`, which is the place for qualifiers. The runner then fills in each declared metric id in the `grade` field of every case in `results.jsonl`, the per-case scores file.